Claude editing project files directly on the folder's current branch, in a new local Code session, can follow from a fallback that Claude Desktop v18.19841.1 introduced on 2026-12-01. The trigger was a worktree folder that couldn't be set up. Such a session used to stop, and after the change a user-started one usually began in the project folder and displayed a notice. Settings has a Worktree location option for choosing a different place.